**User profile access types on two cloud platforms**

The access type of a user profile, the record whose ID attributes Claude requests to an end customer, takes the value `application` or `passthrough`. Amazon Bedrock supports both values, and so does Claude Models on Google Cloud (Google managed). On either of these two platforms, a profile of type `application` works and a profile of type `passthrough` works too.